AI has returned some output, and a builder is unsure whether to trust it. Assessing that output first, and acting on it only afterward, is a competency of its own in Claude Academy's AI Fluency for Builders course. Any concern about judging or trusting what AI produces falls under it, and the 4D Framework for AI Fluency gives it the name Discernment.